**`Marketplace "<name>" is already added from a different source`**

Claude Code reports this error when you pass `--marketplace <source>` on the plugin install command, in a session or from the shell, and the fetched catalog shares its name with a marketplace you already added from another source. The existing marketplace is kept, and the plugin isn't installed. A full message looks like this:

```text
Marketplace "acme-tools" is already added from a different source (github:acme/plugins). To use this source instead, remove that marketplace first with /plugin marketplace remove acme-tools.
```